A grocery delivery startup has sketched a chat assistant as a tangle of separate bots, one each for search, orders, and recipes. The architect suspects there is a simpler shape and wants a worked design to measure the sketch against.

The Claude for commerce blueprint offers one for a customer-facing shopping agent and a merchant agent for store operators. Its design has six themes: a single agent with skills, UI components as tools, harness-enforced safety, prompt caching, memory, and evals. In the shopping agent, for example, five skills load on demand, products and the cart appear as UI components in the conversation, and cart writes accept only product IDs that a catalog or order tool returned in that session.

For the reasoning behind the design, the architect can read the engineering post "A guide to the anatomy of effective commerce agents" at https://claude.com/blog/the-anatomy-of-effective-commerce-agents. The reference code is at https://github.com/anthropics/commerce-agents.